**Where did the header line go?**

Kofi reviews configuration changes for an operations team. His Claude Code mod displays a patch in a terminal pane, and he notices that the line starting with `@@` has vanished and that a few words look darker than their neighbors.

That is how Claude Code renders a `Code` element given `format: 'diff'`. Line numbers take the place of the `@@` line. Removed lines are shaded red and added lines green. When a removed line and an added line are alike, the words that differ get a stronger shade.

```javascript
Code({
  format: 'diff',
  source: '@@ -1,3 +1,3 @@\n # Mods\n-A mod is a plugin.\n+A mod is a plugin that runs code.\n Read on.',
})
```

Here, "that runs code" stands out. The VS Code extension instead shows `source` as plain text, without line numbers or diff shading.